**`"status": "running"` on a first result**

`"status": "running"` on a `tool_result` block makes it a running result. Sent as a call's first result, it makes that call async on the Claude API:

```json
{
  "type": "tool_result",
  "tool_use_id": "toolu_01",
  "content": "Started job 12. The tests are still running.",
  "status": "running"
}
```

Only calls to custom tools can be async, and the model has to support async tools. If Claude's response contained other calls, answer them in the same message, just as you normally would.